Admit has been clicked in a custom waiting room built on the Zoom Video SDK for web, yet the customer never moves into the main session. This failure has its own entry in `common-issues.md`, the Video SDK web troubleshooting file of the partner-built Zoom plugin for Claude in anthropics/knowledge-work-plugins. That file attributes it to a transfer message sent over the command channel that the customer did not receive, and titles the case "Command channel transfer message is 'missed'".